**Has Anthropic written anything on rolling out Claude Cowork to a whole team, or do we have to work it out ourselves?**

Anthropic has published a guide for this. It announced the guide on April 29, 2026, in an article titled "Deploying agentic AI across the enterprise with Claude Cowork." The guide walks through how to deploy Claude Cowork, Anthropic's agent for desktop work, across a business function. Four areas are covered: where to start, how to structure your pilot, common use cases, and best practices for driving adoption at scale. Anthropic says it put the guide together to help teams get the most out of Claude Cowork, so it addresses both the first steps of a rollout and the later work of spreading use more widely.